**What arrives when a self-hosted deployment asks for a token**

An authorization server receiving a token request from a self-hosted Claude Managed Agents deployment sees the RFC 7523 JWT bearer grant type, a `resource` parameter that names an MCP server, a `scope` parameter, and a signed JSON Web Token. The token's `typ` follows a draft specification titled Workload Authorization Grant. This JWT is the deployment's workload authorization grant, which it trades for an access token.